**Frequently asked questions: reading back what the Claude Files API holds**

These answers apply to `client.files` in the Claude API Python SDK, version 0.124.0 or later, with no beta header. The Files API stores files under IDs for use in messages, and is not offered on Amazon Bedrock or Google Vertex AI.

*Do I need to write pagination code to see every file?*

No. Loop over the list result itself and the SDK fetches page after page automatically. Reach for `.data` only when the first page is all you want, because it holds nothing more.

```python
for f in client.files.list():
    print(f"{f.id}: {f.filename} ({f.size_bytes} bytes)")
```

*What does each listed entry tell me?*

As the loop shows, an entry has an `id`, a `filename` and a `size_bytes` value.

*My listing shows a report that I uploaded. Can I fetch its contents?*

No. `client.files.download` works only on files that the code execution tool or skills created. Files that a user uploaded can't be downloaded, so hold on to your originals.

*How do I save a downloadable file?*

Pass its ID to `download`, then call `write_to_file` on the result with a path.

```python
file_content = client.files.download("file_011CNha8iCJcU1wXNR6q4V8w")
file_content.write_to_file("output.txt")
```

*Can I skip the disk?*

Yes. `file_content.read()` gives you bytes and `file_content.text()` gives you text. Both are methods rather than properties, so the parentheses are required.